**Vulnerability scanning that follows code changes**

Keeping up with repositories as they change, following reported vulnerabilities through to a fix, using a team's own context, and linking to other tools over an API and MCP were the capabilities Anthropic announced together on October 21, 2026. They arrived in a new version of Claude Security. Access opened on the day of the announcement, as a public beta offered to Claude Enterprise customers.